**Q: Our escalation contact just changed. I assume that means sitting through the entire setup interview for the AI Governance Legal plugin again?**

No, a single change does not require that. The AI Governance Legal plugin for Claude includes a skill named `customize`, which offers guided customization of your AI governance practice profile. It lets you change one thing without re-running the whole cold-start interview, which is the interview in which the plugin learns your practice. Escalation contacts are among the items that `customize` can adjust, along with risk posture and use-case registry entries. Run `customize` and update the contact there.